**Question from a developer porting a prototype:** So far I've only hit Claude Managed Agents by hand from a terminal. Before I turn this into a real service, what throttling numbers do I need to know?

**Answer:** Two numbers govern the endpoints of Claude Managed Agents (currently in beta), and both are set per organization. Create endpoints, such as the ones that make agents, sessions and environments, allow 300 requests per minute. Read endpoints, such as retrieve, list and stream, allow 1,200 requests per minute. Your service has to stay within each one. Those two figures aren't the complete picture, because your organization's spend limits and its usage-tier rate limits apply in addition to them.